**We spin up Claude Managed Agents sessions from a Python script and tune them later. Which async tools decisions can't wait until later?**

Two of them are locked in when the session is created. Async tools (beta, header `managed-agents-2026-04-01`), which let the agent keep working while its tool calls run, are turned on only in the create request, and the setting can't be changed afterward:

```python
session = client.beta.sessions.create(
    agent=agent.id,
    environment_id=environment.id,
    async_tools={"type": "enabled"},
)
```

The second decision is the spending limit. Async tools can add runtime and token costs, and a session budget is how you cap them. The budget has to be in this same request, because you can't add one later. The call above sets no budget. If you set one, its amount is in cents, so "500" means $5.